Someone using Word on an Android device or an iPad cannot use Claude there through the add-in, and neither can someone whose copy is a perpetual or volume-licensed Word 2016 or 2019. A Microsoft 365 subscription is not sufficient if the build is too old: Windows needs Version 2205 or later, and Mac needs version 16.61 or later, along with macOS 13.3 or later. Falling into any of these groups means Claude for Word will not run.